Share, the control for giving people access to a Claude artifact, starts the people you add at comment access. For teammates in your organization to add shared entries and change them alongside you, you give them more access from within Share. Shared entries are what people enter into a custom artifact (an interactive page Claude builds for a request) that has been set up to save them.